**Porting an interceptor from the Anthropic Java SDK to the C# one. What are the matching names?**

Two pieces need translating: the call that forwards a request to the next handler, and the way middleware is registered on the client.

| | Forward the request | Register two middleware |
|---|---|---|
| Java | `nextClient.execute(request, requestOptions)` | `.addInterceptor(first).addInterceptor(second)` |
| C# | `next(request, cancellationToken)` | `Handlers = [first, second]` |

Java chains one `.addInterceptor` call for each middleware, and C# assigns all of them to `Handlers` together. The second argument of the forwarding call changes as well, from `requestOptions` in Java to `cancellationToken` in C#. In either language, registration happens when you create the client, and the middleware returns the forwarded call's response or a replacement for it.